# Decision guide: choosing a mouse action in the Claude computer toolset

The computer toolset of the Claude beta Messages API offers several mouse actions, each identified by the `name` of a tool use block. The right one depends on the goal.

**To click something,** use a click action. `left_click`, `right_click` and `middle_click` press the left, right and middle button respectively, and `double_click` double-clicks the left button. All four act at a specified (x, y) pixel coordinate. When `coordinate` is omitted, they act wherever the cursor currently is.

**To hover,** use `mouse_move`. Its input, `BetaComputerMouseMoveInput`, takes a `coordinate` of exactly two numbers, the first counted in pixels from the left edge and the second from the top edge. The action's description restricts its purpose: "Use this ONLY to hover without clicking; otherwise use a click action directly."

**To drag between two points,** use `left_click_drag`, which clicks and drags the cursor from `start_coordinate` to `coordinate`.

**To press and release as separate steps,** use `left_mouse_down` and `left_mouse_up`. The first presses the left button at the current cursor position and holds it. The second releases the left button.

**To move through content,** use `scroll`. Like the click actions, it works at a given (x, y) pixel coordinate, or at the cursor's current position if `coordinate` is omitted. The description of `BetaComputerScrollInput` says not to use PageUp/PageDown for scrolling.